A director of engineering, Martin, has to present his team's quarter on Thursday. He planned to get an outline from Claude Code and paste it, heading by heading, into a blank deck.

The bundled `/slides [brief]` skill in Claude Code skips the pasting. It makes a new presentation as a Claude Slides artifact and fills it from the brief he gives.

```
/slides a quarterly review of the platform team
```

Three conditions must all hold: Claude Code v2.1.265 or later, a session where artifacts are available, and an account where the Slides template is available. Otherwise the command doesn't appear, so if Martin can't find `/slides` in his menu, those are the things to check. Claude Desktop on a third-party provider has separate requirements of its own.